`BetaStopReason::MAX_TOKENS->value` is what `$message->stopReason` equals when a response was cut off in the PHP SDK's beta tool runner for the Claude API. On that branch, read the current limit, double it, and pass it to `setMessagesParams()`, which discards the truncated message so that the next iteration retries. The example breaks at a ceiling of 8192. Array keys are camelCase, matching the `toolRunner()` named parameters. `$getWeather` is a previously defined tool.

```php
use Anthropic\Beta\Messages\BetaStopReason;

$runner = $client->beta->messages->toolRunner(
    maxTokens: 1024,
    messages: [
        ['role' => 'user', 'content' => 'Write a full weather report for ten European capitals.'],
    ],
    model: Model::CLAUDE_OPUS_5_6,
    tools: [$getWeather],
    maxIterations: 10,
);

foreach ($runner as $message) {
    if ($message->stopReason === BetaStopReason::MAX_TOKENS->value) {
        $current = $runner->getParams()['maxTokens'];
        if ($current >= 8192) {
            break;
        }
        $doubled = min($current * 2, 8192);
        $runner->setMessagesParams(['maxTokens' => $doubled]);
    }
}
```